A plant director receives a recommendation to buy one of two packaging lines. Out of curiosity he nudges one priority by a couple of points in the attached sheet, and the other line comes out ahead. He is left asking whether the recommendation established anything.

By the standard of the trade-study-report skill in the Claude for Manufacturing plugin, a ranking that holds only at the typed weights did not. A trade study ranks options by scores multiplied by criterion weights, and the skill says: "If the ranking only holds at exactly the weights as typed, it isn't a finding. It's an artifact of where the sliders happened to sit." The way to tell a finding from an artifact is the sensitivity analysis, in which the ranking is recomputed as the weights move across a plausible range. The skill tells Claude to run it on every study.